"Unknown failure" appeared on the dashboard of a video-editing service after Claude ran a shell command to bundle some exports. Camille, the developer, had copied her list of known failures from the part of the app that handles Python runs.

That list is one short for shell commands. In the Claude Messages API, a `bash_code_execution_tool_result` block, which reports on the `bash_code_execution` tool, can contain a `bash_code_execution_tool_result_error`. Its `error_code` takes one of five values: `invalid_tool_input`, `unavailable`, `too_many_requests`, `execution_time_exceeded`, or `output_file_too_large`. The first four are also the codes of a `code_execution_tool_result_error`; `output_file_too_large` is the addition.

Camille's corrected Python constant:

```python
BASH_ERROR_CODES = {
    "invalid_tool_input",
    "unavailable",
    "too_many_requests",
    "execution_time_exceeded",
    "output_file_too_large",
}
```